**Preparing the gateway's configuration before the image build**

The Claude apps gateway image for AWS needs a completed `gateway.yaml` before it is built, with no `REPLACE_ME` placeholder left in it. Operators using the `examples/gateway/aws` bundle from the `anthropics/claude-code` repository, a sample for customer-managed infrastructure, don't write that file from nothing. They copy a template, in which the optional keys already appear as comments, and fill in each placeholder with their own value. The template to copy is `gateway.yaml.example`.